A game studio's tools programmer remembers Claude showing her a code snippet halfway through a Cowork task, yet the studio's logs hold no reply record for that moment.

Claude can write to the user by calling a message tool, and Cowork's OpenTelemetry monitoring (Team and Enterprise plans) treats such messages specially. If model response text is captured, the message is logged as a separate `assistant_response` event, with the text in `response` and a `tool_use_id` attribute. The `tool_result` event for that call has the same `tool_use_id`, so the two can be matched. If response text isn't captured, the message has no model response event at all.

She checks two things: that the studio's content capture settings capture response text, and that her app is Claude Desktop 18.19841.0 or later, which the separate event requires.